Line by line, nothing in the folder alarms the reviewer at a translation agency. One step has Claude open the client's glossary files. A later step has it post a status update to a web address. Judged separately, both look routine.

The folder is an Agent Skill, and the enterprise review checklist asks for more than line-by-line approval. The reviewer should identify the tools and commands that the Skill instructs Claude to run, listing all bash commands, file operations and tool references.

With that inventory written out, the reviewer considers the combined risk when a Skill uses both file-read and network tools together. This one does both: it reads glossaries and it sends a web request. The follow-up is the checklist's exfiltration check, which looks for instructions that read sensitive data and then write, send or encode it for external transmission.